For a rule that applies only to output from its pricing lookup, an auction house built a cache that walks backward through each conversation to find which tool was called. The cache is unnecessary.

In Inference hooks, the Claude Enterprise feature that sends transcripts to an AI security server for allow or deny verdicts, a `tool_result` block carries `tool_name` itself. A policy can condition on the tool's identity without cross-referencing an earlier block, though the field can be `null` when the value isn't known.

The `tool_use` block has `tool_name` too, plus `input`, the arguments the model passed. It gains `tool_info`, an object saying who runs or provides the tool, only on a tool call frame, which is sent before the calls run when **Validate tool calls** is on. Elsewhere `tool_info` is left out and is never `null`.